**Coordinator plus two subagents on Amazon Bedrock. The coordinator's session has a narrow role and the research subagent was defined with a broader one. Which role does the subagent use?**

It uses the narrow one. In Claude Managed Agents on Amazon Bedrock (beta), subagents in a coordinator's session run as the session's IAM role. The role in a subagent's own `execution_identity`, the field that names the role for an agent's sessions, is not the one used there.

The session's role comes from the coordinator agent's `execution_identity`, unless the session names another role. Whatever permissions your research subagent needs during that session therefore have to be on the session's role, and both subagents will run as that same role.